`name` and `config` are the named arguments given to `$client->beta->environments->create`, the Anthropic PHP SDK call that sets up a Claude Managed Agents environment. `name` is a string such as `'my-dev-env'`, and `config` is an associative array describing the environment. The call returns an object whose `id` property has the form `env_...`.

```php
$environment = $client->beta->environments->create(
    name: 'my-dev-env',
    config: ['type' => 'cloud', 'networking' => ['type' => 'limited', 'allow_package_managers' => true, 'allow_mcp_servers' => true]],
);
echo "Environment ID: {$environment->id}\n"; // env_...
```